**A rating cannot quietly drop**

An early screening marked a project as high-risk. Weeks later its sponsor, Beth, hopes the full write-up will simply come back low so that the launch can move.

That cannot happen without explanation under the `pia-generation` skill, which writes Privacy Impact Assessments (PIAs) in the privacy-legal plugin of Anthropic's anthropics/claude-for-legal repository. The skill carries severity from upstream outputs as a floor. It follows the plugin's cross-skill severity floor rule, kept under `## Shared guardrails` in `~/.claude/plugins/config/claude-for-legal/privacy-legal/CLAUDE.md`.

In practice, an activity that a `use-case-triage` result rated high-risk cannot become a PIA concluding low-risk without stating why and what changed. A lower conclusion for Beth's project remains possible, but the PIA has to give the reason and identify the change since the triage.